An engineering director's developers run Claude Code in their terminals, and the operations staff use Cowork on laptops and phones. The company is on Claude Enterprise. He wants the security team to see what happened in those sessions, and so far he has relied on people pasting excerpts into tickets.

The Claude Compliance API covers this for Claude Enterprise. It gives access to session content from Cowork (via Claude, Claude Desktop and Claude Mobile) and from Claude Code (via the CLI, meaning the command-line interface, and Claude Desktop). That content includes prompts and responses, tool call content, and skills and artifacts content captured as transcript text.

He asks the organization's Primary Owner, the only role that can do so, to enable the Compliance API in Organization settings > API. After an access key is created, the team connects the instance to a supported security platform.